**Why MCP event polls never partly succeed**

A poll for MCP events either succeeds or fails as a whole, so a client has no mix of per-item successes and failures to handle. The reason is that one request covers a single subscription (an event name plus its arguments). A failure comes back as an ordinary JSON-RPC error response of kind `NotFound`, `Forbidden`, `InvalidParams` or `Unsupported`. SEP-3415, the MCP Events extension (Final, created 2026-10-05), sets this rule for the `events/poll` method.